**Q: Our prompt template has a long paragraph about keeping memory files tidy. Is it pulling its weight, or can we cut it?**

You can start without it. The description of the Claude API memory tool (`memory_20250818`, which stores files under `/memories` through your own handler) already tells Claude to keep the memory directory organized, so that instruction doesn't need repeating.

Bring a reminder back if cluttered memory files appear anyway. A short reinforcement in your prompt covers it:

```text
Note: when editing your memory folder, always try to keep its content up-to-date, coherent and organized. You can rename or delete files that are no longer relevant. Do not create new files unless necessary.
```

The note asks for current and coherent content, cleanup of irrelevant files, and restraint about new ones.